**Capping CPUs, memory and time on an nf-core run**

Eight CPUs, 32 GB of memory and 24 hours are the example limits for an nf-core pipeline run that needs its resources capped. They are written as extra flags for the `nextflow run` command:

```bash
--max_cpus 8 --max_memory '32.GB' --max_time '24.h'
```

The limits are optional, labeled "if needed" in the nextflow-development skill, which Anthropic's knowledge-work-plugins repository includes in its bio-research plugin for running the rnaseq, sarek and atacseq pipelines.